**Audit fields of a federation issuer**

The audit fields of a federation issuer, as shown in the example response of the Claude API's beta List Federation Issuers endpoint (`GET /v1/organizations/federation_issuers`), are six in number. They form three pairs of a timestamp and an actor ID:

```json
{
  "created_at": "2024-10-30T23:58:27.427722Z",
  "created_by_actor_id": "created_by_actor_id",
  "updated_at": "2024-10-30T23:58:27.427722Z",
  "updated_by_actor_id": "updated_by_actor_id",
  "archived_at": "2019-12-27T18:11:19.117Z",
  "archived_by_actor_id": "archived_by_actor_id"
}
```

Archived issuers are listed only when the request sets `include_archived=true`.